The `exp` claim of a Claude Code self-hosted session token marks its expiry, and a service must reject the token once that time is in the past. Anthropic issues these tokens with a four-hour lifetime by default and an eight-hour maximum. Before expiry, the runner refreshes the token and pushes the new value to the session, and subprocesses Claude starts after the refresh inherit it. A single session can therefore present several distinct valid tokens over its lifetime. Self-hosted environments are in public beta on Team and Enterprise plans.